# The agent and its toolset in Claude Managed Agents

In Claude Managed Agents (beta), an *agent* is the definition that sessions run: it sets the model, the system prompt and the available tools. Where the work happens is configured separately, in an *environment*. The Anthropic Python SDK creates an agent on the Claude API with `client.beta.agents.create`, and the object that comes back exposes `id` and `version`.

```python
from anthropic import Anthropic

client = Anthropic()

agent = client.beta.agents.create(
    name="Coding Assistant",
    model="claude-opus-5-6",
    system="You are a helpful coding assistant. Write clean, well-documented code.",
    tools=[
        {
            "type": "agent_toolset_20260401",
            "configs": [
                {"name": "web_search", "enabled": False},
                {"name": "web_fetch", "enabled": False},
            ],
        },
    ],
)

print(f"Agent ID: {agent.id}, version: {agent.version}")
```

A single `tools` entry of type `agent_toolset_20260401` enables the prebuilt agent tools, a group that includes bash, file operations and web search, among others. The short form `{"type": "agent_toolset_20260401"}` is the toolset without per-tool settings.

An agent should hold only the tools that its task needs, and the `configs` list is how the group is narrowed. Each entry names a tool, and `"enabled": False` turns that tool off. The agent above is meant to write a short Python script, a job that never touches the web, so `web_search` and `web_fetch` are both disabled.

Leaving the web tools on has a dependency outside the agent definition. When the environment uses `limited` networking, its `allowed_hosts` list governs web search and web fetch, although both run outside the sandbox. If the list names no hosts, the two tools come back with no pages or search results. A research agent in such an environment therefore needs both the enabled tools and its hosts on that list.